An intern's placement at an aquarium-maintenance software firm ended on Friday, and her manager struck her from the list of people allowed to try the prerelease Claude account login. He then marked the ticket "access fully ended" and moved on.

That label claims more than the platform promises. In Sign in with Claude, a beta feature, the **Test users** list controls who can sign in while the OAuth app is in testing. Taking an address off it doesn't guarantee an instant cutoff: tokens that your app already holds for that person might keep working until they expire.

The next time she tries to sign in during testing, she sees a message that the app is in testing, and the app receives `access_denied` if she returns to it. Don't count on the removal to invalidate tokens issued earlier.